A 401 or 403 that Claude reports in a Claude Tag thread can come straight from your own infrastructure. With AWS roles, Google Cloud identities, and authorization servers, a refused token exchange surfaces as a 502 beginning `injection failed`. One federated agent access connection type passes its refusal through instead, so Claude relays whatever status was returned, usually one of those two codes. That connection type is the gateway.